**The tool picker and nested-session tool names**

The tool picker in the in-app configuration window of Claude Desktop on third-party (3P), and in the Enterprise Admin Console, doesn't list the two names that block nested sessions (separate sessions that Claude starts for a task in Code):

```text
mcp__ccd_session__start_session
mcp__ccd_session__hand_off_to_session
```

To add them to `disabledBuiltinTools`, import the full configuration as JSON with the names included. An import in the Enterprise Admin Console replaces the configuration, so begin with the current configuration and add the names to it.